A patent-search assistant scans prior filings for 20 minutes and passes partial matches to Claude. One Claude response comes back empty and is discarded, and then more partial matches arrive while the scan continues.

The assistant uses async tools on the Claude Messages API. After a response is left out of `messages`, new results go into the last `user` message, which allows one result per call. For another running result, the existing block decides the action.

If the block is the call's first running result, leave it as it is and hold the new matches back, because output doesn't belong there.

If the block is a progress update, meaning a later running result with output, replace it with one block that has both outputs and the new result's `status`. Otherwise, the earlier matches are lost:

```json
{ "type": "tool_result", "tool_use_id": "toolu_02", "status": "running", "content": "Batch 1: 4 matches. Batch 2: 7 matches so far." }
```